The Security page of the Claude Console, at platform.claude.com/settings/security, holds the switch labeled **Allow API keys to perform sensitive actions**. When an admin turns it on, API keys may send sensitive Admin API requests, such as changing a member's role or removing a workspace member, which they're blocked from by default. The switch also extends that reach to anyone holding a leaked key, so it should go back off as soon as no tool or job relies on it.